Inconsistent behavior in a macOS Zoom Video SDK app following an update suggests that the wrapper and the native SDK are on mismatched versions. Media state that gets stuck suggests something else: event listeners bound wrongly or in the wrong order, or a problem with permissions or a device. Both mappings come from the Fast Decision Tree in the Video SDK macOS runbook, which ships with the Zoom plugin for Claude in Anthropic's knowledge-work-plugins repository.